**On a Windows box with Hyper-V, an older Claude Code build kept failing MCP logins with "No available ports for OAuth redirect", though nothing blocks local listeners. What was going on?**

The version is a likely explanation. Claude Code opens a local listener to receive the OAuth callback when you sign in to a remote MCP server. Before v2.1.268, it didn't fall back to an operating-system-assigned port, so the message also appeared when only the ports Claude Code picked itself couldn't be bound. That can happen on Windows hosts where Hyper-V reserves port ranges covering the ports Claude Code picks from.

On v2.1.268 or later, look for something preventing Claude Code from listening on `127.0.0.1`, such as security software or a sandbox policy.